**I set up the anthropic-sdk-python repo with uv. Am I stuck typing `uv run` in front of every script forever?**

No. In the anthropics/anthropic-sdk-python development environment, once it has been set up with `uv` (the tool the repository uses to manage dependencies), there are two ways to run a script. You can use the prefix each time, as in `uv run python script.py`. Or you can activate the virtual environment manually, after which the prefix can be left off:

```sh
$ source .venv/bin/activate

# now you can omit the `uv run` prefix
$ python script.py
```

CONTRIBUTING.md lists both approaches, so pick whichever suits your workflow.